**Q: Admin here. Is there a way to make people check Claude Tag's output before it lands in the channel when their personal connectors are involved?**

On the Enterprise plan, yes. An admin can require the user's review of every result before it posts. The requirement concerns work that Claude Tag does in a channel with a user's personal connectors, meaning that user's own connectors, which Claude uses only for that user's tasks after they allow it.

The reviewer is the user whose connectors are in use, and the work runs with their permissions and is recorded under their name. With the requirement on, that person sees each result first, before it is posted. Confirm that your organization is on Enterprise before you plan around this control.